**Decision guide: should a Files API upload from Go carry an expiry?**

Files uploaded to the Claude Files API with the Anthropic Go SDK can be given an expiry at upload time. The setting is the `ExpiresInSeconds` field of `anthropic.FileUploadParams`, passed to `client.Files.Upload`. Four questions settle whether and how to use it.

**How long will messages need the file?** The allowed window runs from 3,600 seconds (1 hour) to 7,776,000 seconds (90 days), in whole seconds measured from the upload. A file needed for one day fits with `anthropic.Int(86400)`. A file needed for six months falls outside the range, so it can't be covered by a single expiry.

**Is that period known in advance?** It has to be, since the expiry can't be altered once the file is uploaded. Too short a value has a visible cost: any message request that references the file after it expires fails.

**Is the aim a guarantee that the data is gone?** Expiry doesn't provide one. It isn't a guaranteed-deletion control, and data-handling plans shouldn't assume that an expired file's data has been deleted.

**Does other code need to tell the two kinds of file apart?** The `ExpiresAt` field of the file's metadata answers this. A file with an expiry reports the time there, and a file without one reports the zero `time.Time`.

All of this applies to `client.Files` called with no beta header, which requires Go SDK 1.65.0 or later.